**Fixing a typo in turn two**

*My chat UI lets people correct an earlier message, and I patch it in place before the next Claude API call. It's usually one word. Surely that's harmless for caching?*

Size isn't the test. An edit to anything already sent can restart the prompt cache, and a one-word correction is still an edit. When the cache restarts, the next call reprocesses content it would otherwise have read from cache, and the first token arrives later. Keep the history append-only: add new messages at the end and leave earlier ones exactly as they were sent. For your UI, that could mean sending the correction as a new message. Check the usage data on responses to see whether cache reads hold up.